**Decision guide: subscription login, API key or linked billing for Claude**

The right way to authenticate to Anthropic services depends on which software is making the requests.

**You are using Anthropic's own apps.** A Claude subscription fits. The plans are Free, Pro, Max, Ultra, Team and Enterprise, and they let subscribers authenticate with OAuth tokens or other methods. Only subscribers can use a plan, and its included usage is designed for ordinary use of native Anthropic applications, among them the Claude web, desktop and mobile apps and Claude Code.

**You are using third-party software, a tool or a service.** Open-source projects fall in this group too. The preferred method is an API key from Claude Console or a supported cloud provider. Where an app offers linked billing, that is also a preferred method. Linked billing means linking your own Claude Console organization to the app and paying Anthropic directly, with no API key shared.

**You are a paid subscriber who wants to use a third-party tool with your plan.** This isn't guaranteed. Anthropic may, at its discretion, let paid subscribers who have enabled usage credits use certain third-party tools to reach services included in paid plans. It reserves the right to take that usage from usage credits rather than from subscription limits, and any resulting usage credit charges are yours to pay.

**You are building a product, application or tool for other people.** Use API key authentication through Claude Console or a supported cloud provider. You can additionally offer linked billing, so that each customer connects their own Claude Console organization to your app and pays Anthropic directly.